Claude Tag works from its own accounts, but it can also access an individual's tools and respond on that person's behalf when doing so makes sense. It asks for permission every time. Claude Tag is the product that adds Claude to a channel in a team workspace like Slack, and it is available for Team and Enterprise accounts.